**Pauses newer than the backup in self-hosted Claude Managed Agents**

A pause that was applied after a backup was taken is undone when that backup is restored on a self-hosted Claude Managed Agents server. Forced stops, archives, and deletes from the same period are reversed too. To keep the pause in effect, bring the system back in stages: restore the database, start the servers and nothing else, pause the agents again with an administrator's credential, and allow sandboxes to start only after that.